Every Monday, Keiko in IT operations gets a list of new hires who need to be asked to join the company's Anthropic organization. She handles them one by one and later struggles to remember whom she already asked. A small Rust onboarding job would do both chores.

Organization invites in the Anthropic Rust SDK cover this, through the beta resource `client.beta().organization().invites()`. To make an invite, she calls `create(InviteCreateParams)`, which sends `POST /v1/organizations/invites` and returns a `BetaOrganizationInvite`. To look up a single one, `retrieve(InviteRetrieveParams)` calls `GET /v1/organizations/invites/{invite_id}` and returns the same type. For the overview she was missing, `list(InviteListParams)` calls `GET /v1/organizations/invites` and returns `Page<BetaOrganizationInvite>`.

```rust
// create_params: InviteCreateParams
client.beta().organization().invites().create(create_params).await;

// list_params: InviteListParams
client.beta().organization().invites().list(list_params).await;
```